**Q: `--server everything-server-default` seems to do nothing in the MCP Inspector web UI, and the TUI errors on it. Am I spelling it wrong?**

Your spelling is fine. `--server <name>` picks one named server out of a catalog or config file, but only the CLI uses it to select. The MCP Inspector's web client accepts the flag, ignores it with a note, and lists every server in the file. The TUI doesn't define the flag at all, so you get an unknown-option error; drop it there and choose the server interactively. In the CLI it selects as you expect:

```bash
mcp-inspector --cli --config ./servers.json --server everything-server-default --method tools/list
```